**Runbook review: SSH readiness steps for Claude Desktop on third-party (3P)**

A teammate drafted a runbook for a Linux SSH server on port 2222. Its goal is to prepare for the security change under which commands that Claude runs in chats and tasks, in 3P and Claude for Government, stop connecting to servers with only older encryption.

```bash
# Step 1: check
ssh -o "KexAlgorithms=-diffie-hellman-*,mlkem*,sntrup*" -o "HostKeyAlgorithms=-ssh-dss*,ssh-rsa*" -p 2222 git.example.com
# Step 2: on "no matching key exchange method found", replace all methods with ecdh-sha2-nistp521
# Step 3: on "REMOTE HOST IDENTIFICATION HAS CHANGED", always run:
ssh-keygen -R git.example.com
```

**Step 1.** The command is correct. State that it is rerun after each change, and list the passing results: a trust or password prompt, a successful sign-in, or `Permission denied` followed by methods such as `(publickey)`.

**Step 2.** Change "replace" to "add." The method `ecdh-sha2-nistp521` goes alongside the server's current key exchange methods.

**Step 3, safety.** "Always" is unsafe, because the warning can mean interception. Removal is appropriate only if a host key was recently added. Otherwise, don't remove or trust any keys, and contact the security team. Even after a known addition, first read the fingerprint of the key type that the warning names, working on the server itself and not over this connection. For an ECDSA key on Linux or macOS:

```bash
ssh-keygen -lf /etc/ssh/ssh_host_ecdsa_key.pub
```

If it differs from the fingerprint in the warning, stop and involve the security team.

**Step 3, syntax.** Use the host name shown in the warning, and include the port when it isn't 22:

```bash
ssh-keygen -R "[git.example.com]:2222"
```

**Missing step 4.** Repeat the check, and trust the server only when the prompt displays the identical fingerprint.